To show a customer-facing shopping agent and a staff-facing merchant agent working from the same catalog, Anthropic's anthropics/commerce-agents repository includes four runnable demos built around the fictional company ACME. Retail carries the plain ACME name, travel is ACME Travel, telecom is ACME Mobile, and entertainment is ACME Tickets. Both agents run in every demo. The four folders, `retail/`, `travel/`, `telecom/` and `entertainment/`, sit in the repository's `examples/` directory.